Writing typed client code for a nonprofit's agent project, Dmitri reaches the part that describes network settings for a stored secret. He needs to know whether to model it as one fixed object or as a choice between shapes.

It is a choice between two. For Managed Agents vault credentials in the beta Claude API, `BetaManagedAgentsCredentialNetworkingParams` is a union type, meaning a value takes one of several listed forms:

```
BetaManagedAgentsCredentialNetworkingParams =
  BetaManagedAgentsUnrestrictedCredentialNetworkingParams
  or BetaManagedAgentsLimitedCredentialNetworkingParams
```

One member is the unrestricted variant and the other is the limited variant. Dmitri models the networking parameters as either `BetaManagedAgentsUnrestrictedCredentialNetworkingParams` or `BetaManagedAgentsLimitedCredentialNetworkingParams`, with a branch in his code for each of the two.